A choir director's bot works, and the three people who need it are approved. He asks whether he can leave the default setting as it is, with newcomers still able to request an approval code.

The Telegram plugin in Anthropic's claude-plugins-official repository advises against that. Its `/telegram:configure` skill treats `allowlist`, with a defined list of senders, as the goal for every setup. It describes `pairing`, the default policy, as a temporary way to capture Telegram user IDs that aren't yet known: "Once the IDs are in, pairing has done its job and should be turned off."

The skill tells Claude never to frame `pairing` as the correct long-term choice and not to skip the lockdown offer. For the director, the change is one command, which stops anyone else from triggering pairing codes:

```
/telegram:access policy allowlist
```